An MCP server sometimes needs an interaction with the user that does not pass through the MCP client at all. The Model Context Protocol handles this by letting the server point the user to a trusted URL in the browser, where the exchange happens out of band. This behavior is the `url` mode that proposal SEP-1036 (created 2025-07-22, status Final) added to elicitation, a client capability that already existed for gathering information from users. Changes made to the protocol after finalization are found in the current specification, not in the proposal.